Outbound traffic at a car wash loyalty app passes through a proxy that forwards only to listed addresses. The network engineer needs the exact URL before the app can reach Claude through AWS, and the backend developer asks how much of her Claude API request code she can keep.

Claude in Amazon Bedrock serves the Messages API on the `bedrock-mantle` endpoint, and its URL has the region in the host name:

```
https://bedrock-mantle.{region}.api.aws/anthropic/v1/messages
```

For `us-east-1`, the address is `https://bedrock-mantle.us-east-1.api.aws/anthropic/v1/messages`. The path, `/anthropic/v1/messages`, stays the same when the region changes.

The backend developer can keep her payload structure, because the request body has the shape used on the Claude API. Her stream reader also carries over, since streamed responses arrive as standard server-sent events (SSE).